Amazon Bedrock's Messages API supports keep-tail compaction in beta, letting an application summarize older turns and keep recent turns verbatim. The models listed are Claude Fable 5.1 and 5, Claude Mythos 5.1 and 5, Claude Opus 5.5, 5, 4.8 and 4.7, Claude Sonnet 5.5 and 5, and Claude Haiku 5.5. Absent from the list are Claude Fable 5.2, Claude Mythos 5.2, Claude Opus 5.6, Claude Sonnet 5.6, Claude Opus 4.6 and Claude Sonnet 4.6. Amazon Bedrock (bedrock-runtime) has a separate list.